**The Context field of the New project dialog**

**Context** is an optional field in the **New project** dialog for Claude Code projects (public beta). It takes the GitHub repositories the project works on, plus any files, folders, or Google Drive folders that threads, the project's worker sessions, should read. Click **+** for each item. Add the repositories that most tasks need rather than every one the work might touch. More can be added later in **Project settings > Environment**.